**Q: Lambdas are awkward in my loop because I assign to a local variable. Does the Claude Java SDK let me inspect response blocks with a plain `if`?**

It does. Besides the `Optional` accessors `.thinking()` and `.text()`, `ContentBlock` (one item of a Claude API response's `content()` list) offers check-and-unwrap pairs such as `isThinking()` and `asThinking()`. The first returns a boolean, and the second returns the block as that variant. The unwrap call throws when the block is a different variant, such as a text block, so run the check first.

```java
String reasoning = "";
for (ContentBlock block : client.messages().create(params).content()) {
    if (block.isThinking()) {
        reasoning = block.asThinking().thinking();
    }
}
```